Seeing "AWS" in the name, a developer moving a crossword-clue generator to Claude Platform on AWS starts rewriting model strings in the Amazon Bedrock style, with `anthropic.` prefixes. The rewrite is unnecessary and produces the wrong IDs.

Claude Platform on AWS takes the Claude API model IDs. For Claude Haiku 5.5:

```
Claude Platform on AWS:  claude-haiku-5-5
Amazon Bedrock:          anthropic.claude-haiku-5-5
```

For a model that has an alias on the Claude API, Claude Platform on AWS uses the dateless form of the name.

The two services also differ on when models retire. Claude Platform on AWS follows Anthropic's first-party model lifecycle, whereas Bedrock decides its own lifecycle dates. The developer can keep `claude-haiku-5-5` in the configuration and watch Anthropic's schedule for that model.